Two deadlines matter to Aaron, a project coordinator who uses an internal assistant built on Claude with Amazon Bedrock. He types: "What is March 12th, 2025 + 50 days? Also, what is March 12th, 2025 + 100 days?" The developer behind the assistant wonders whether the second calculation has to wait for the first.

It doesn't. Tool calls are parallelizable when they don't depend on each other, and here both start from the same date and neither needs the other's result. The assistant has a date tool called `add_duration`. Claude could return one assistant message with two tool use parts (the pieces of a message that request a tool call): one `add_duration` request for 50 days and another for 100 days.

Some versions of Claude often make such calls sequentially instead. A developer-defined batch tool, which invokes several other tools from one call, makes a combined request far more likely.